**Q: Where in a Claude API request do I control thinking, and is there one setting that's safe on every model?**

Use the request's `thinking` field, but don't count on one universal value, because each model decides what a value does. Some models leave thinking off until you set the field. A model that has only extended thinking, which is deprecated, rejects adaptive thinking with a 400 error:

```text
adaptive thinking is not supported on this model
```

The default for `display`, which controls the thinking text you get back, is also set per model. Many default to `"omitted"`, which returns a signature and no text. Requests that use thinking carry limits as well: adaptive thinking, for instance, takes no `budget_tokens`, so set effort instead. To check a model, read `capabilities.thinking.types` from the Models API.